How little can you configure and still have valid email settings for self-hosted Claude Managed Agents? Three values are enough: an SMTP server, a sender address and the addresses that receive alerts. Leaving one out has a serious effect. A file that names the SMTP server and the sender but lists no recipients keeps the whole server from starting, and the same happens with any other `mail` setting, the password excepted, while one of the three is missing. Their keys are `mail.host`, `mail.from` and `mail.recipients`.